A pub quiz organiser asked Claude for twenty geography questions with answers. While reading them through before the event, she found that one answer was simply wrong, although it was written in the same helpful tone as the other nineteen. She wondered whether she had broken something.

What she ran into has a name: "hallucinating" information. In its attempt to be a helpful assistant, Claude, Anthropic's AI model, can occasionally produce responses that are incorrect or misleading. A faulty answer may look correct on the page, so its wording gives no reliable signal. For her quiz, the practical step is to avoid treating Claude as her only source of truth and to verify each answer elsewhere before printing the sheet. She can also press the thumbs down button on the faulty response, which tells Anthropic that this particular reply was unhelpful.